The booking portal of a veterinary clinic is being ported from a Python prototype to PHP. In the prototype, Claude's tools needed nothing beyond typed functions, and the developer is hunting for the same shortcut in the new language.

In the Claude SDK for PHP, `BetaRunnableTool` wraps a run closure around a schema that the developer writes by hand. The Python shortcut came from the Tool Runner (beta), which builds schemas from function signatures. A raw JSON Schema is needed in three cases: `BetaRunnableTool`, the manual approach to tool use, and SDKs that have no tool runner support. For the clinic, the definition takes the raw form:

```json
{
  "name": "book_visit",
  "description": "Call this when an owner asks for an appointment",
  "input_schema": {
    "type": "object",
    "properties": {
      "pet_name": {"type": "string", "description": "Name of the animal"}
    },
    "required": ["pet_name"]
  }
}
```